For an afternoon, the developer of a shipping-container tracking assistant looked through an existing workspace's settings for a way to convert it to the customer-owned-storage setup. The company uses Claude Platform on AWS, and the workspace is on Legacy ZDR (Zero Data Retention).

The route to Enterprise Frontier Safeguards (EFS), currently in beta, is a new workspace in this case. With Legacy ZDR on Claude Platform on AWS, or on Claude Models on Google Cloud (Anthropic managed), the organization creates a workspace and selects **Enterprise Frontier Safeguards** as it creates it. The developer then directs the tracking assistant's requests to the new workspace and follows the EFS setup guide for the platform. EFS applies once the setup takes effect, and data written earlier remains where it was written until it expires.